Sign-in to Microsoft failing for every member of an agency, after an administrator added transcript or channel-message access, points to missing tenant-wide approval. A user-consent policy that lets members approve permissions themselves does not help here; only **Grant admin consent** in Microsoft Entra does. The rule covers `OnlineMeetingTranscript.Read.All`, for reading meeting transcripts, and `ChannelMessage.Read.All`, and requesting either one is enough to block sign-in to the Microsoft 365 connector in Claude Desktop under Claude for Government.